**Direct calls to Claude Code's LSP tool**

Claude Code's LSP tool, which draws on a running language server, can be called by Claude directly to navigate code. It supports seven kinds of lookup:

- jumping to a symbol's definition
- finding all references to a symbol
- getting type information at a position
- listing the symbols in a file
- searching for a symbol by name across the workspace
- finding implementations of an interface
- tracing call hierarchies

These calls work once a code intelligence plugin has activated the tool, which doesn't happen in cloud sessions.